**Checking a plugin's origin before adding it to a Claude Tag Bundle**

Being published by Anthropic isn't always enough for a plugin to be added. The Anthropic marketplace it comes from must not be hidden by your organization, and some such plugins require someone to add the marketplace or approve the plugin in claude.ai beforehand. Organization-owned plugins are eligible too, while a member's personal plugin never is. Whatever the owner, content scanning must not be withholding it. Missing any of these makes the beta Claude Tag API, available to Claude Enterprise organizations only, return `400` with `plugin_not_available`.